Certifying more than 15,000 partner reps around the world is a program that traditional coaching by itself would have found extremely difficult to scale, according to a customer case study from Anthropic. Google Cloud reached that number with AI roleplay practice. The tool it used was Yoodli, the experiential learning platform whose AI personas are built on Claude.